Writing a prompt and checking how Claude answers it are two steps that can both happen in a browser tab. Consider an engineer who wants to see whether a summarization prompt works before putting it into an application on Claude Platform. That engineer can visit https://platform.claude.com/, compose the prompt, and run the test on the spot. The tool at that address is called the Claude Console.